**Q: Agent wrote the file, no download chip. assistant-ui Managed Agents quickstart. What do I check?**

Check first whether `files.list({ scope_id })` is enabled for your organization. That call lists the files a Managed Agents session produced. It is newer than the rest of the API and may not be enabled everywhere.

The quickstart, which lives in anthropics/claude-quickstarts, handles the failure quietly. `lib/managed-agents/session-files.ts` catches it and still returns the mounted uploads, so you will see the files you uploaded but not the outputs the agent wrote. The download restriction holds either way: a request for anything that is not in the session's file set is still refused.